**Briefing for Reviewers of Plugin Settings Scripts**

This briefing lists four things to check in a bash script that touches a `.claude/plugin-name.local.md` file, the markdown-with-YAML-frontmatter settings file of a Claude Code plugin. The checks draw on `parsing-techniques.md` in the plugin-settings skill of the plugin-dev toolkit, part of Anthropic's claude-plugins-official repository.

**Writes.** The guide's rule is to always use a temp file and an atomic move, which prevents corruption. The expected shape is:

```bash
TEMP_FILE="${FILE}.tmp.$$"
sed "s/^field_name: .*/field_name: $NEW_VALUE/" "$FILE" > "$TEMP_FILE"
mv "$TEMP_FILE" "$FILE"
```

**JSON output.** A script can feed the file's markdown body back to Claude as a prompt by emitting `"decision": "block"` with the body as `"reason"`. The guide first shows a version that concatenates strings in `echo`, then marks as important that `jq -n --arg` constructs JSON more safely with user content:

```bash
jq -n --arg prompt "$PROMPT" '{
  "decision": "block",
  "reason": $prompt
}'
```

**Comparisons.** Values pulled out with grep and sed are text. A boolean is therefore compared as a string, as in `[[ "$ENABLED" == "true" ]]`. A number should pass the regex test `[[ "$MAX" =~ ^[0-9]+$ ]]` before an operator such as `-gt` is applied to it.

**Absent values.** The guide has two patterns for a setting that the file lacks. A field with a default is replaced by that default when `[[ -z "$VALUE" ]]` holds. An optional field is used only when `[[ -n "$OPTIONAL" ]] && [[ "$OPTIONAL" != "null" ]]` holds, so an empty result and a literal `null` are both skipped.